**We already call Claude in Amazon Bedrock via `bedrock-mantle` with a bearer token. I assume I can reuse that client, token and model ID for Managed Agents?**

None of the three carries over. The SDK reaches Claude Managed Agents on Amazon Bedrock (beta) through a different client from the one you use for Claude in Amazon Bedrock (`bedrock-mantle`). The bearer tokens and model IDs from that setup don't work with Claude Managed Agents.

Sign requests with an IAM role's credentials, and give the agent an inference profile ID, such as `us.anthropic.claude-sonnet-5-5` in a US region. In Python, the Managed Agents client is created like this:

```python
from anthropic import AnthropicBedrock

client = AnthropicBedrock()
```